`ANTHROPIC_FOUNDRY_API_KEY`, `ANTHROPIC_FOUNDRY_RESOURCE` and `ANTHROPIC_FOUNDRY_BASE_URL` are environment variables that the Anthropic SDK's Foundry client reads automatically when they are defined. For API key authentication to Claude in Microsoft Foundry, the client requires an API key plus either a resource name or a base URL. The first variable holds the key and the second holds the resource name, such as `example-resource`. The third holds a full base URL, such as `https://example-resource.services.ai.azure.com/anthropic/`, and is an alternative to the resource name in every SDK except C#.